**How exactly does moving a new instruction into `messages` save my cache?**

Position is the reason. A prompt cache hit needs the start of the request to match a recent request exactly, and the top-level `system` field is near that start. A mid-conversation system message, meaning an entry with `"role": "system"` in the `messages` array, puts the instruction at the end of the history:

```json
{"role": "system", "content": "Keep answers under three paragraphs from here on."}
```

Nothing ahead of that message has changed, so the existing cache entry still matches. The API processes only the appended message as fresh input. This works in the Messages API on supported models such as `claude-opus-5-6`. On a model without support, migrate to a supported one or use the top-level `system` field.